A name, an email address, a Claude plan, and a phone type (iPhone or Android) are what the sign-up form asks for. You may also describe what you do and what you would hand off first. Existing Claude users should supply their account's email, because access is tied to the address given. The form opens from "Join the waitlist" at claude.com/product/claude-duet and is sent with "Submit." It puts you in line for Claude Duet, a research preview for Pro, Max, and Ultra users in five countries, and you are notified by email when your turn comes.